**Design note: rules for a Claude sales territory project**

A project in Claude applies its instructions to every chat started in it, so it is the place for rules that should hold across all work on a territory. A sample set for sales contains three rules.

*Evidence.* Claude states a fact or figure about an account only when it appears in a project file, the seller's email or the CRM, and it puts the origin and date next to it. Anything else gets marked as unconfirmed.

*Audience.* Internal numbers stay out of whatever a customer could read. The rule names pipeline coverage, deal size, forecast category and discount limits.

*Action.* Claude does not send or update anything until it has asked the seller.

These instructions are an example, and the details should be changed to match the team.

To see them at work, begin with a task you have done several times already, since you will recognize a good result. Two tasks built on the same account facts make a useful pair. A territory review deck is meant for internal readers, and a manager can comment on each slide before the meeting. A customer one-pager is a designed page for the customer with the internal numbers left out. In the deck, check that each figure shows where it came from and when. In the one-pager, check that none of the four internal numbers appears.